A medical coding specialist is looking at a state Medicaid page with dozens of links and needs to know which ones lead to actual billing rules. The state policy crawl in the fraud-detection skill of Anthropic's healthcare plugin (repository anthropics/healthcare) faces the same choice on every state's index page. Its instructions, `state-policy/CRAWL.md`, tell Claude to identify policy and billing-guideline documents by looking for labels such as "Provider Manual", "Policy Guidelines", "Billing Guidelines", "Coverage Policy", "Clinical Coverage" and "Provider Handbook", along with per-specialty PDFs. Claude applies this after opening the page in Chrome and reading its text, and the documents it identifies become entries in that state's config file.